Analytics chat, the Enterprise plan feature for asking Claude about organization usage, does not show real-time data. Its data is refreshed daily, and the tables that it reads are typically updated within one to two days. The date shown on each result reflects the most recent data available. If that date is more than two days behind, contact Support.